The keep-going condition after a mid-loop grader fix in `/claude-api hillclimb` has two parts: under the new grades, the variant that was best remains best, and its lead over baseline (the app's starting version) holds. When both are true, tuning of the Claude-powered app continues. If the ranking flipped or the lead collapsed into noise, the previous rounds were optimized against the wrong signal. The user is then shown a before/after table of grades, with a proposal to restart the loop from baseline.